A volunteer who runs a community garden's inbox wants newsletters filed away automatically. She knows some TypeScript and is experimenting with the email-agent demo in anthropics/claude-agent-sdk-demos, but she assumed she would have to write her own mailbox helpers.

Listeners, the demo's scripts that react to events such as a received email, get those helpers through `ListenerContext`. The demo's UI State and Components Specification lists them as existing methods. Five take a single `emailId` string: `archiveEmail`, `starEmail`, `unstarEmail`, `markAsRead` and `markAsUnread`. Two also take a label string: `addLabel(emailId, label)` and `removeLabel(emailId, label)`. Every one of the seven returns `Promise<void>`, so she awaits each call and gets no value back.

```typescript
await context.addLabel(email.messageId, 'Newsletters');
await context.markAsRead(email.messageId);
await context.archiveEmail(email.messageId);
```

Those three lines, placed inside her handler, label the message, mark it read and archive it.